An engineering manager, Dafydd, wants his Model Context Protocol (MCP) working group's founding document to be self-contained. His draft has grown long because he pasted in the general rules for how MCP groups work, so that newcomers would find everything in one place.

An MCP group charter is meant to be narrower than that. It records only five things about the group: its mission, scope, leadership, membership and operations. It does not restate the rules in the MCP "Working Groups and Interest Groups" document, since those rules apply to every group.

Dafydd should delete the pasted rules and check each remaining paragraph against the five topics, keeping what describes his own group. If he wants one of the shared rules to read differently, editing his charter is not the way to do it, because those rules are changed by a Process SEP (Specification Enhancement Proposal).